The Anthropic Software Directory Terms require a way to receive vulnerability reports. The submitter of Software to an Anthropic directory, whether it is an MCP server, Skill folder, plugin, app, or other software, container, or data, agrees to implement and maintain a mechanism for receiving reports of security vulnerabilities from Anthropic and from third parties. The submitter also agrees to investigate those reports with a reasonable standard of care.